A product shown with an emoji tile and no picture is expected behavior in the ACME retail demo. Products without an image file in the storefront's `public/products` directory deliberately fall back to emoji tiles that are built into the storefront. The credits file for that directory says so in these words: "Products without an image here intentionally fall back to the storefront's built-in emoji tiles." The storefront in question is `examples/retail/storefront-web`, part of the retail example in the anthropics/commerce-agents repository on GitHub.